An advisor has six family meetings tomorrow and wants to walk into each knowing what the family owns, what it is planning for and what was discussed before. That information sits in three different systems. Anthropic's guide "The AI Investment Firm" describes the distinctive process for wealth management firms and financial advisors as a brief on each household before the meeting, drawn from holdings, the financial plan and the CRM, the customer relationship management system. The guide recommends that these firms start with Claude on client review prep, portfolio reporting, meeting notes and follow-ups. For this advisor, the household brief covers preparation, and meeting notes and follow-ups cover the work after each family leaves.